`claudeMdExcludes` is a Claude Code setting that developers can use to skip CLAUDE.md files belonging to teams whose code they never touch. Anthropic mentions it in its advice for monorepos, alongside a recommendation to give each team's directory its own subdirectory CLAUDE.md. With that layout, teams load only their own conventions into Claude Code's context.